**Q: How many moods does the desk pet in Anthropic's claude-desktop-buddy repo have?**

It has seven, and the repository calls them states: `sleep`, `idle`, `busy`, `attention`, `celebrate`, `dizzy` and `heart`. The desk pet is Anthropic's example ESP32 device that connects to the Claude desktop apps over Bluetooth Low Energy (BLE). Each state pairs a trigger with an animation. `sleep` shows when the bridge is not connected, `idle` when it is connected with nothing urgent, and `busy` when sessions are actively running. `attention` means an approval is pending, `celebrate` marks a level up, `dizzy` follows a shake of the device, and `heart` follows an approval given in under 5 seconds. All eighteen ASCII pets have an animation for each of the seven states.